Whether a Claude Enterprise user-management request to the Admin API needs a beta header depends on what it touches. Calls about members or invites go without one. Calls about groups or custom roles require `anthropic-beta: ce-user-management-2026-07-13`. For reading, all of the user-management `GET` endpoints are also open to an Admin API key with the scope `read:org_audit`. This user-management capability is in beta.